On a new laptop, a consultant installs the partner-built Zoom plugin for Claude from Anthropic's knowledge-work-plugins repository, asks for his recent recordings and is turned away before any data arrives. The message reads `401 Unauthorized`.

The error reference in the plugin's `zoom-mcp` skill explains this response: the bearer token, which is the credential sent to Zoom's hosted MCP server, is missing or was rejected at the endpoint. The fix has two steps. First, he sets the environment variable that the bundled connector expects, using a Zoom user OAuth access token:

```bash
export ZOOM_MCP_ACCESS_TOKEN="your_zoom_user_oauth_access_token"
```

Second, he restarts Claude or re-enables the plugin, so that the bundled MCP server definition is restarted. He can then confirm that the client sees `recordings_list`, `search_meetings`, `get_meeting_assets` and `get_recording_resource`.